Midway through the season, a farm co-op's planning assistant on the Claude API has to begin opening a shared field-notes file through a tool, but its running conversations never declared a file reader. Simply adding one to `tools` is an edit for the preserved-thinking check, which verifies that the conversation before each `thinking` block is unchanged.

The way around it uses the beta `mid-conversation-tool-changes-2026-07-01`: append the tool with `defer_loading: true`, then announce it with a `tool_addition` block. This works only if `tools` already contains a non-deferred tool, such as the co-op's weather lookup.

For a conversation with no such tool, the developer moves the notes' text, deletes all earlier `thinking` and `redacted_thinking` blocks once, between tool rounds, as a recorded strip, and adds the file reader as a regular tool in that same request.